Retrieving table schemas and creating issues are two jobs that an Agent Skill might hand to MCP (Model Context Protocol) tools. For the first, the Skill's instructions point Claude to the `bigquery_schema` tool on the server named `BigQuery`. For the second, they point to the `create_issue` tool on the server named `GitHub`. Each instruction writes the server and tool together as one fully qualified name:

```markdown
Use the GitHub:create_issue tool to create issues.
Use the BigQuery:bigquery_schema tool to retrieve table schemas.
```